Suppose a calendar tool rejects a 15-person event because it allows at most 10 attendees. An agent built on the Claude API should catch that failure and pass the message along, which leaves Claude the options of explaining the limit, asking the user to clarify, or trying again with fixed input. The message goes in an ordinary `tool_result` block, and one field distinguishes it from a success: `is_error`, set to true. In Python, with `block` as the `tool_use` block that failed:

```python
{
    "type": "tool_result",
    "tool_use_id": block.id,
    "content": "Too many attendees (max 10)",
    "is_error": True,
}
```